# Incident review: a lifecycle rule that failed the bucket check

This illustrative review concerns a customer-owned storage bucket that receives Sealed Safety Data for an organization on the Claude API with organization webhooks (beta).

**Monday afternoon.** An engineer added a lifecycle rule to the bucket. Objects kept arriving.

**Tuesday morning.** Anthropic's check, which runs once a day, failed the bucket, and `external_storage.failed` arrived about 15 minutes afterward, the usual delay. The gap since Monday was expected: storage events can trail the real change by a day or more.

**Triage.** The bucket's `status.healthy` field was `false`. The responder told the Anthropic account team at once, a single time for this failure, since Sealed Safety Data that doesn't reach a bucket might be lost. To size the impact, she listed workspaces with `include_default=true` and the `anthropic-beta: efs-2026-10-01` header. Two workspaces had the bucket's ID in an `external_storage_id` field under `inference_data_privacy`.

**Lost time.** An hour went to suspecting a false alarm because writes succeeded. The check also fails on a changed setting, and an added lifecycle rule is such a setting. The rule was removed.

**After the fix.** `status.healthy` stayed `false`, as it usually does until the next check passes. The responder scheduled another read of the bucket for about a day after `status.last_checked_at`, the time of the latest check with a result. She planned to repeat the repair steps if the value was still `false`.

**Wednesday.** The scheduled read showed `true`. The team hadn't made closure depend on `external_storage.recovered`, which usually follows a passing daily check within minutes but might not arrive. A second message told the account team that the bucket worked again, so they could confirm whether Anthropic needed to recover data from the failure period.